"How to prompt with intent" is one of the topics in Anthropic's on-demand webinar "Best Practices: Claude for Excel and Claude for PowerPoint." Prompting with intent means moving from basic requests to more deliberate techniques. According to Anthropic's description, these techniques let a user target specific slides or cells, chain edits without losing context, and get outputs from Claude that match the standards and voice of the user's organization.